Minutes from a town's allotment society meetings are condensed by a small Go utility that asks Claude for a summary. Nobody watches the text arrive. The utility reads the reply incrementally and only needs the complete result at the end, to save as a file.

In the Claude API Go SDK, this calls for streaming with accumulation, which means building one message out of the stream's events. The whole pattern has five steps: open the stream, defer its close, declare an empty message, feed it every event, then check the stream's error.

```go
stream := client.Messages.NewStreaming(ctx, params)
defer stream.Close()
message := anthropic.Message{}
for stream.Next() {
    if err := message.Accumulate(stream.Current()); err != nil { log.Fatal(err) }
}
if err := stream.Err(); err != nil { log.Fatal(err) }
```

`params` is the `anthropic.MessageNewParams` for the request. After the last check, `message.Content` holds the complete response. The Go stream offers no `GetFinalMessage()` shortcut.